Separate agent IDs in the signed grants and separate access tokens: that is what Claude Managed Agents agents get even when they all draw on one vault. Identity stays per agent because the stored credential describes only the MCP server to be called. Such credentials have type `wag` and belong to workload authorization grants, a Claude API beta available by request. The shared vault comes from this Python SDK call, and its `vault.id` is what you supply when adding credentials:

```python
vault = client.beta.vaults.create(display_name="Service accounts")
print(vault.id)
```